**Worked Example: Adding a Document Conversion Tool with Claude Code**

An existing Python project needs a new tool that converts a document at a given path to markdown. The recommended Claude Code workflow splits the job into three requests: provide context, get a plan, then implement.

**Request 1: context.** Identify the files relevant to the feature and have Claude read them before anything else.

```
> Read the math.py and document.py files
```

Reading these files gives Claude samples of the project's coding patterns and shows it existing functionality to build upon. The plan below relies on one such piece, the existing `binary_document_to_markdown` function.

**Request 2: a plan, without implementation.**

```
> Plan to implement document_path_to_markdown tool:
1. Create a function that:
- Takes a file path parameter
- Validates the file exists
- Determines file type from extension
- Reads binary data from file
- Leverages existing binary_document_to_markdown function
- Returns markdown string
2. Add appropriate documentation
3. Register the tool with MCP server
4. Add tests
```

Item 3 refers to the project's server for MCP (Model Context Protocol), an open standard. At this stage you want Claude to think through the problem and lay out the approach and steps. Tell it specifically not to write any code yet, so that the conversation does not jump straight to implementation.

**Request 3: implementation.** Once the plan is solid, the final prompt is short:

```
> Implement the plan
```

Claude writes code based on the files it read and the plan you built together. It creates the function, updates the necessary files, writes the tests, and runs the test suite to verify that everything works correctly.